In Claude Code's `bypassPermissions` mode, most tool calls run without any review. As a result, prompt injection or actions you didn't intend can go unchecked. If the goal is to be interrupted less often, use auto mode instead: a classifier model reviews actions there, which gives you background safety checks with far fewer permission prompts.